Kepler, a plugin in the Claude marketplace for sourced financial analysis and model building, is built for financial analysts. Its listing gives three examples of this audience: buy-side analysts, equity researchers and asset managers. The listing also characterizes the intended use, saying that the plugin is meant for all workflows where "probably right" isn't good enough.